# Claude Desktop 20.10192: what shipped and what became more reliable

Two Claude Desktop builds carry the date 2026-12-29: v20.10192.0 and its update, v20.10192.1. The release notes of 20.10192.0 applied to the update too. Both builds bundled Claude Code 2.1.358. For administrators of SSH hosts, both listed SSH helper version b1ed95ffed62b0c8bc4407649cafdd5df48a5df8 and SSH host launcher contracts 1 (sessions) and 2 (plugin commands).

The general improvements in v20.10192.0 dealt mostly with things going wrong partway through work.

**Interrupted tasks.** When a task on the user's computer hit an error or crashed and the user pressed Try again, Claude was now told not to repeat what it had already finished, such as a message that it had posted. A second change concerned commands that ran out of time in a task: Claude now saw whatever they had printed up to that point.

**Crashed web pages.** In the built-in browser, more tabs reported a crash instead of staying white. Pressing Reload then restored what the user had typed in many forms, though the release did not promise this for every form.

**Pasted symbols.** Text pasted from Word, Excel, PowerPoint, and web pages kept symbols such as μ correct in many more cases. The fix was partial. Some pastes could still alter a symbol, for example turning 25 μg into 25 mg, so units and doses still had to be checked after pasting.